The budget of a Claude Managed Agents (beta) session, the spending cap set at session creation, also controls whether dynamic workflow runs keep executing. When the session reaches the budget, its runs pause. Raising the budget or removing it resumes the runs that the budget paused. On the event stream, `workflow_run.status_idle` marks a paused run without giving the reason, and `workflow_run.status_running` is sent again on each resume after a pause at the budget.